A front-end developer is building a type-ahead box in an internal admin portal, so that colleagues can look up the region labels defined for their Claude projects. Her first version downloads every label and filters them in her own code.

The Claude Admin API can do the filtering. List Project Tag Values, which returns the values on a project tag key's list, takes an optional `prefix` query parameter. Only values beginning with that text come back, and letter case is ignored, so `eu` matches both "Europe" and "eu-west":

```
GET /v1/organizations/apps/project_tag_keys/{project_tag_key_id}/values?prefix=eu
```

The text must be 1 to 256 characters long, so she omits the parameter while the box is empty. Later pages must repeat the same `prefix`. The Admin API for project tags is in beta for eligible Claude Enterprise organizations.